**Q: Can Claude Desktop on 3P just send our users' single sign-on token straight to Amazon Bedrock? I figured Bedrock would validate it.**

Amazon Bedrock itself does not accept that token, so you need something in between. When you use `inferenceIdpOidc` (the OpenID Connect identity provider object in Claude Desktop on third-party (3P), since version 2.7032.0) on Bedrock, point `inferenceBedrockBaseUrl` at a proxy that checks the token. The proxy must verify the token's audience (`aud`), or it will accept any token from your tenant.

One more key is needed in this setup: list your models in `inferenceModels`. The `inferenceIdpOidc` object is used when `inferenceCredentialKind` is `external-idp`.